Halfway through connecting a game studio's internal bug tracker to claude.ai, the engineer changes plans. An Owner already issued a credential that lets the deployment register certificates automatically, but the team now prefers to supply certificates itself.

For an MCP tunnel in Claude Enterprise deployed to Kubernetes, that credential is the setup token, which the stack's setup component uses to add a certificate authority (CA) to the tunnel. Switching to your own certificates has a first task when the tunnel already has such a token: revoke the setup token and check the tunnel's CAs. After that, carry on with the certificate setup, and skip the revocation step when it comes up later.

The rule covers both forms of "your own certificates": the "Your own CA" option (`caSecret: tunnel-ca` in `values.yaml`) and the "Your own server certificate" option (`serverCertSecret: tunnel-tls`).